# How to find the keys for models and cost display in Claude Desktop on 3P

Use these steps to pick the managed-configuration keys that govern models in Claude Desktop on 3P (third-party). Every key below is in the Connection category.

1. **Decide on the available models.** `modelDiscoveryEnabled` is the Model discovery setting, `inferenceModels` is the Model list, and `deniedModels` is Disabled models.
2. **Choose the defaults.** `defaultModelEffort` corresponds to Default model effort, and `alwaysStartWithDefaultModel` corresponds to Always start with the default model. The setting that the app labels "Use 1M wherever it's available" is `modelPrefer1mContext`.
3. **Set up the cost display.** `inferenceModelPricingEnabled` is Show estimated cost, `inferenceModelPricing` is Model pricing, and `inferenceModelPricingMultiplier` is Price multiplier.
4. **Consider the model catalog.** `modelCatalogEnabled` is named Model catalog metadata, and `modelCatalogUrl` is named Model catalog URL.
5. **Check how each key will be delivered.** A key can go in an MDM profile or the local configuration file, or come back from a bootstrap server, unless a label in its entry says otherwise. A key with an "Admin Console" badge additionally works with Admin Console deployments.

The last step splits the list in two. All six model selection keys from steps 1 and 2 have the Admin Console badge, and so do the three pricing keys from step 3. Neither catalog key from step 4 has it, so an organization that manages models and prices through the Admin Console should not count `modelCatalogEnabled` or `modelCatalogUrl` among its Admin Console settings.